**Q: Does my laptop need to stay on for Claude Duet to work?**

No. Claude Duet has a virtual machine with its own browser, so neither your laptop nor your phone has to be on. Anthropic stated this in the October 21, 2026 changelog entry that announced Claude Duet, a new app in which Claude acts as a proactive agent, as a research preview. The same announcement says that Claude does the tasks you hand it in Claude Duet and keeps going after you step away.